The AppTweak API plugin, made by AppTweak, appears in the Claude marketplace under two categories: Engineering and APIs. Its developer tier is shown as Verified. The marketplace explains the label in these words: "Verified plugins come from developers whose identity Anthropic has verified." The tier therefore describes the developer behind AppTweak API and records that Anthropic has verified who that developer is.